**Merging duplicate donor records**

A food bank's database holds thousands of duplicate donor entries. A volunteer developer wants an agent that compares candidate pairs and merges them under clear rules, and it has to be both quick and capable.

Claude Sonnet 5.6 (`claude-sonnet-5-6`) fits this job. It offers the best combination of speed and intelligence for well-scoped coding, agent, and enterprise workloads, and a rule-bound merge task is well scoped.

One default matters if the prototype was built on Claude Sonnet 5.5. Requests that don't set an effort level run at `high` on Claude Sonnet 5.5 and at `medium` on Claude Sonnet 5.6. To stay at `high`, the developer sets it explicitly. A level doesn't mean the same amount of thinking on each model, so several levels should be tested on real donor pairs.